**True or false: five claims about Linked billing setup**

Linked billing is a Claude Platform beta in which customers link their Claude organization to your OAuth app and pay for their Claude usage in your product.

**"Every app should enable Offline access."** False. Keep it off when the back end bills solely with the operator service account's own credential. Enable it to bill with customers' own access tokens, for instance when a sandboxed agent or other code outside your full control calls Claude, or when you want all billed requests to carry the customer's token.

**"Flipping the Offline access switch gives me refresh tokens for existing customers."** False. The switch on the **Permissions** tab only permits the `offline_access` scope. You still request `billing:attribution offline_access` at approval, and already-linked customers must approve again. You don't unlink them first.

**"A code refused for a missing default workspace can be retried."** True. Linking ends with exchanging a one-time code for a connection. With no default workspace, that fails with `unauthorized_client`, but the code survives: set the workspace and resend it inside its 5 minutes.

**"An archived default workspace can be restored if tokens break."** False. Once a customer is linked, archiving it revokes all OAuth tokens running in it, permanently.

**"No authentication warning means setup is complete."** False, since that is one check among several. The **Client authentication** tab in the Claude Console must also show the identity provider, **Expected audience**, operator service account, and default workspace. The **Permissions** tab must show `billing:attribution` on under **Billing**, plus **Offline access** if you chose refresh tokens.